The initiating-coverage skill in Anthropic's financial-services repository includes an example dialogue showing a failed input check. The user writes "Use initiating-coverage, Task 5 for Tesla", asking for report assembly with no earlier work done. In the example, Claude checks Task 1 (company research), Task 2 (financial model), Task 3 (valuation) and Task 4 (charts), marks each "NOT FOUND", and declares "VERIFICATION FAILED". It then lists those four tasks to complete in order before returning to Task 5 and ends with "Would you like to start with Task 1 first?"